**I want to read some of my Claude eval's cases closely. How many, and is grabbing the top rows of the file fine?**

Draw a proper sample instead of the top rows. For the close read, which is Tier 2 of a three-tier case-set audit, take twenty to fifty cases. If your cases have a `tags[0]` value (the first entry in the case's tags), stratify across it so that the sample is spread over those groups. If they don't, sample uniformly at random. Then apply per-case checks to each sampled case, such as whether the success criteria are unambiguous. When Claude or a teammate is doing the audit, read a handful of raw cases yourself too, since human eyes on raw cases catch things no checklist does.